Nobody at a ski resort can explain two lines in the Python script that Claude runs to fetch lift status. The contractor who wrote them admits to picking values that seemed to work:

```python
TIMEOUT = 47  # Why 47?
RETRIES = 5  # Why 5?
```

The script is part of an Agent Skill, a `SKILL.md` instruction file with bundled files that Claude can run. Unexplained magic numbers like these are called "voodoo constants," a term tied to Ousterhout's law, and Skill scripts should avoid them. The reasoning is practical: if the author doesn't know the right value, it is unclear how Claude would determine it.

Configuration parameters should be justified and documented. The resort's developer works out a defensible value for each setting and adds comments stating why it was chosen, such as how long the requests typically take.